**Will this Claude Tag entry match a request that fits the path but not the method?**

*Hey folks, I'm trying to predict what happens with a `POST` to `/docs/intro` on `example.com`, given this `match`:*

```json
{"hosts": ["example.com"], "methods": ["GET", "HEAD"], "path_patterns": ["^/docs/"]}
```

This entry won't match it. All four fields you can send in `match` (`hosts`, `ports`, `methods`, `path_patterns`) are lists, and a request has to fit at least one item in every list. Your request fits the host and the path pattern but neither method. Only `hosts` is required; the other three have defaults when you add an entry without them. To drop the path restriction, send `path_patterns` as `null`, which matches every path. The Claude Tag API is a beta for Claude Enterprise organizations only.